**Q: We run a tabletop where one big vulnerability with a working exploit lands on a Monday morning. Still good enough?**

Possibly not. That scenario, one critical CVE (Common Vulnerability and Exposure) with a working exploit hitting on a Monday, is the one Anthropic's post "Preparing your security program for AI-accelerated offense" calls the standard exercise. Anthropic says that, given the improved AI capabilities it is seeing, this assumption "might be unwise." To truly stress-test your responses, the post recommends running a tabletop for five simultaneous incidents, a version of the exercise in which five incidents hit in the same week.